A new staff scientist copies a pipeline command, deletes the parts he assumes are optional, and then wonders whether the program will pick a reference genome and a set of callers by itself.

For nf-core/sarek, the parameter table in Anthropic's Bio-Research plugin shows no default for either of these. `--tools` takes a comma-separated list of tools, such as callers and annotators, and `--genome` takes values such as `GRCh38` or `GRCh37`. Since neither has a default value, the germline, somatic and exome example commands set both explicitly:

```bash
nextflow run nf-core/sarek -r 3.7.1 -profile docker \
    --input samplesheet.csv --outdir results --genome GRCh38 \
    --tools haplotypecaller,snpeff
```

He should keep both options and switch to `--genome GRCh37` if his work uses that build.